After an update, Hannah's whole mobile team started seeing a warning each time they launched Claude Code. It pointed at permission rules she had written months earlier, named after the individual tools that write files, edit notebooks and search for file names.

The warning was deliberate. Claude Code 2.1.210 (July 14, 2026) added a startup warning for permission rules in three forms: `Write(path)`, `NotebookEdit(path)` and `Glob(path)`, where `path` is the file location that the rule covers. Such rules should be written as `Edit(path)` or `Read(path)` instead.

Hannah goes through the team's permission rules and finds each one that uses a flagged form. She rewrites it with `Edit(path)` where she meant changing files and with `Read(path)` where she meant reading them. Then she restarts Claude Code to see whether any flagged rule is left.